A task queue at a board-game publisher reschedules any failed job with longer and longer delays. One Claude project removal has been bouncing through it for days.

Waiting does not help here. When the Claude Compliance API refuses `DELETE /v1/compliance/apps/projects/{project_id}` on a project in the new projects experience because of "sessions attached to it that this API cannot delete", every resend gets the same 409 until the cause is gone. The queue should hand the job to a person.

If a thread is connected to the owner's computer, the owner can disconnect the computer from the thread in Claude, resolve the thread, or delete the thread; the delete can then be sent again. Alternatively, the owner can in most cases delete the project in Claude, though that can also leave some sessions. Should both routes fail, contact your Anthropic representative with the `request-id` response header.